**How do I identify a specific request when reporting a problem to Anthropic?**

*One of my Claude API calls from TypeScript returned something odd and I'd like to report it. Is there an identifier I can quote?*

Yes, the request ID. In the Anthropic TypeScript SDK (`@anthropic-ai/sdk`), most methods, `client.messages.create()` among them, return an object with a `_request_id` property. The SDK fills it from the `request-id` header of the response.

```typescript
import Anthropic from "@anthropic-ai/sdk";

const client = new Anthropic();

const message = await client.messages.create({
  max_tokens: 1024,
  messages: [{ role: "user", content: "Hello, Claude" }],
  model: "claude-opus-5-6"
});
console.log(message._request_id); // req_018EeWyXxfu5pfWkrYcMdjWG
```

Put that value in your report to Anthropic.